A studio adding live character dialogue to a game plans to call the Claude Messages API directly over HTTP from its own engine code. The developer needs to know what her parser must handle.

Anthropic recommends the client SDKs for streaming mode. A direct API integration has to handle the server-sent events itself. With `"stream": true`, a response consists of:

1. A `message_start` event.
2. Potentially multiple content blocks. Each has a `content_block_start` event, potentially multiple `content_block_delta` events and a `content_block_stop` event.
3. One or more `message_delta` events.
4. A `message_stop` event.

`ping` events might be dispersed throughout as well. Her parser should allow for several blocks and for more than one `message_delta`, and treat `message_stop` as the final event. If dialogue requests can go through a backend that uses an SDK, that route follows the recommendation and spares her the parser.